A workspace inventory for a civil engineering firm stores one row per Claude session, grouped by claude.ai project. Its maintainer added a shortcut: when a bridge-survey project is deleted, the tool marks all of that project's session rows as removed without checking anything.

The shortcut assumes more than Claude Platform promises. In a Claude Enterprise organization, the Compliance API's Delete project endpoint does delete a project in the new projects experience along with its remote sessions, and a session that is running stops. Some of the project's remote sessions can nevertheless remain.

A 200 from Delete project confirms that the project is gone, not that every remote session went with it. The inventory should record the project as deleted and label its session rows as possibly remaining. The reverse gap also exists: the session list can leave out some older sessions, and the delete can still remove them.